**Two matching IDs in a credential deletion response**

When a vault credential is deleted through the Claude API's beta Delete a Credential endpoint, the same `vcrd_...` value shows up twice in the returned `BetaManagedAgentsDeletedCredential` object:

```json
"id": "vcrd_011CZkZEMt8gZan2iYPQfSkw",
"vault_credential_id": "vcrd_011CZkZEMt8gZan2iYPQfSkw"
```

The values always match, so nothing is lost by reading only one. The one to read is `vault_credential_id`; the deprecated duplicate is `id`.